A tech lead at a healthcare scheduling startup has a dozen services that call Claude with static keys. He likes the idea of dropping those keys but can't risk switching everything in a single release, and his services sit on different clouds.

Moving to Workload Identity Federation (WIF) on the Claude Platform doesn't require a single cutover. WIF replaces static API keys with short-lived credentials based on an identity the workload already has, and API keys continue to work alongside it. An organization can therefore migrate one workload at a time while the others stay on their keys. For the differences between clouds, Anthropic provides setup guides for each identity provider. He can read the guide that matches his first service or open the Claude Console to connect it.